**If a workflow run in Managed Agents is paused, does its clock stop? I'd like to leave one parked for a while.**

The clock keeps going. A workflow run in Claude Managed Agents (beta) is one execution of a multi-agent program written by the session's agent, and its lifetime continues to pass during a pause. A parked run can therefore finish with `timeout_error` without ever resuming. The end of its lifetime is also the only way a paused run ends on its own, so waiting on one means waiting for that point unless you ask the agent to stop it.

Interrupting the session doesn't suppress the ending event. When a run ends after a `user.interrupt`, it still emits `workflow_run.status_ended`, so keep listening for it.